**I cloned anthropics/single-agent-loop-kit from GitHub. What's actually in there, and where do I get oriented?**

The repository describes itself, in its CLAUDE.md, as four things: a Claude Code skill that lives in `skill/`, four scripts, a reference loop, and a runnable example. For a map of how these pieces are laid out, open `README.md`. That file also gives the background: the single agent loop kit is a starter kit for moving a multi-agent system, meaning a router or orchestrator in front of specialist subagents, toward one agent loop that loads skills and tools on demand. The README marks it as a reference implementation that is not maintained and not accepting contributions.